Farid approves tools for a web agency and keeps a simple rule: nothing goes on the approved list until its vendor has released it for general use. His front-end developers already work in Claude Code and keep asking when they may use Claude with their browser too. The request has sat in his spreadsheet marked "check release status".

The product in question is Claude in Chrome, and its status changed with Claude Code 2.1.198. That release, dated July 1, 2026, announced that Claude in Chrome was generally available. General availability is the condition in Farid's rule, so he can update the spreadsheet row, recording July 1, 2026 as the date and 2.1.198 as the Claude Code version that carried the announcement. Developers can see which version they have installed by running `claude --version`.